Before installing the `cma-sandboxes` Helm chart for Claude Managed Agents (beta) on GKE, find out which DNS provider the cluster uses. A Standard cluster shows it in the DNS provider field on its page in the Google Cloud console, and Autopilot clusters run Cloud DNS. With kube-dns and no NodeLocal DNSCache, `cma-values.yaml` can omit `gke` entirely. With Cloud DNS, whether or not that cache is present, the file needs this line:

```yaml
gke: {dns: cloudDns}
```